# Worked example: turning a weekly update into a Claude Skill

Priya asks Claude to draft a team update every Friday. Two weeks in a row she types out the same section headings, asks for the same voice and pastes the same sample. A task that has been explained to Claude more than once is a good candidate for a Claude Skill, a packaged approach that Claude applies automatically. Her repeated format, tone and example are the cue to build one.

She is on the Pro plan and has Code execution and file creation enabled, which Skills require, so she can ask Claude to create the skill. Her description will do most of the work, and it rests on three moves: naming the format, setting the tone and pasting one good example. All three fit in a single message:

```
Create a skill for my weekly team update. The format: three sections, wins, blockers, and priorities, each with at most three bullets. The tone: direct and factual, written for my manager to skim. Here's an example of an update that worked well: [paste one you were happy with].
```

In place of the bracketed text she pastes an update she was pleased with.

Next comes the test. Priya starts a new conversation and makes her usual request: "draft this week's team update from these notes". She then checks two things. The first is whether Claude's thinking shows the skill being read. The second is whether the draft matches the example she pasted into the skill.